Ravi's platform team already has a checker that produces structured results about code coverage. He wants Claude Code to keep a work item open when coverage falls short, and he would sooner send the verdict as data than as an exit code.

A `TaskCompleted` hook accepts a JSON decision for this. Claude Code runs the hook when a task is being marked as completed, either through the `TaskUpdate` tool or when an agent team teammate finishes its turn with in-progress tasks. Ravi's handler returns:

```json
{"decision": "block", "reason": "Coverage is below the team's threshold. Add tests for the new parser."}
```

With `decision` set to `"block"`, the task stays open. Claude receives the `reason` text and keeps working, so Ravi fills it with what is missing. Exit code 2 with a stderr message is the other way to keep a task from closing.